**I'm scripting cleanup of old telemetry destinations and want to log what was removed. What comes back from the Claude API after a delete? An empty body?**

You get a JSON body. The Claude API's Delete a Telemetry Destination endpoint, `DELETE /v1/organizations/telemetry_destinations/{destination_id}`, returns a `DeletedTelemetryDestination` object that confirms the deletion. It has two fields: `type`, which is set to `"telemetry_destination_deleted"`, and `telemetry_destination_id`, a string with the ID of the deleted destination in the form `tdst_...`. A successful 200 response has this shape, with a placeholder standing in for the ID:

```json
{
  "telemetry_destination_id": "telemetry_destination_id",
  "type": "telemetry_destination_deleted"
}
```

For your log, record `telemetry_destination_id` from the response. You can't fetch details later, since a deleted destination can't be read or listed.